**Q: Chatty question, sorry! I'm sketching a diagram of a Claude Managed Agents session with a lead and some helpers. How many event streams do I draw, and do helpers remember earlier turns?**

Start with one. The session-level event stream is the primary thread, and the agent that the session runs reports its activity there. More threads appear at runtime: delegation to subagents spawns them, and a workflow run creates them too.

Subagents do remember. A subagent's thread is persistent and stays available until you archive it, so when the lead sends a follow-up to one it called earlier, that subagent still has everything from its previous turns. Workflow threads differ, because the agent can't send them follow-ups and the server archives each by the end of its run. Managed Agents is in beta (`managed-agents-2026-04-01`).